**Approval lifetime for scheduled tasks and the keep-awake switch**

At a property management company, staff use Claude Desktop to run recurring jobs that call connected tools. The IT lead wants to set centrally how long a tool approval for those jobs lasts, and to decide whether the app's stay-awake option is available at all.

Claude Desktop v2.7032.0 (2026-09-22) added a managed configuration key for each. `mcpScheduledTaskApprovalLifetimeDays` is an integer that sets the scheduled-task tool approval lifetime in days. `keepAwakeEnabled` is a boolean that allows keep awake.

Those are the MDM names, used for plist or registry deployment. If the company delivers settings by local file or bootstrap remote configuration instead, the two values sit in different JSON objects, shown here with type placeholders:

```json
{
  "mcp": {
    "scheduledTaskApprovalLifetimeDays": "<integer>"
  },
  "workspace": {
    "keepAwakeEnabled": "<boolean>"
  }
}
```

The JSON name for the approval lifetime drops the `mcp` prefix because it is nested under `mcp`.